An account that lacks the new Opus or Sonnet gets switched to an older one on Claude Platform on AWS, on Claude Models on Google Cloud (Anthropic managed) and on Amazon Bedrock (Mantle). Claude Code 2.1.354 introduced that switch. A related case arises when a model list permits the earlier default but excludes the new default. Claude Code used to take the list's first entry in that situation, and version 2.1.354 made it keep the earlier default. The setting whose behavior changed this way is `enforceAvailableModels`.